**Copy thread files before clearing space in Claude Desktop**

A Cowork thread's files can be deleted together with the thread when the project coordinator is off or unable to run, such as after an organization turns projects off. Even when the files are kept with the project first, which is the usual case, omitted files go unreported. A thread whose files can't be kept at that moment is usually skipped. All of this describes **Free up space** in Settings, so needed files should be copied before using it. It affects organizations that deploy Claude Desktop with their own model provider.